**Q: We've got a router handing work off to a bunch of specialist subagents and it's getting unwieldy. Does Anthropic have anything for simplifying that?**

Anthropic's GitHub repository anthropics/single-agent-loop-kit contains a skill for this, named single-agent-loop and defined in `skill/SKILL.md`. It takes a codebase where a router or orchestrator delegates to specialist subagents and moves it, in stages, toward one agent loop that loads skills and tools on demand. The skill is meant for requests to audit subagents, to decide which ones to fold, merge, keep or call as tools, to fold a subagent into a skill, or to check whether a fold held up. Folding means turning a subagent into a skill and tools in the main agent. The kit is a reference implementation that is not maintained and does not accept contributions.